**Why a home-screen message opens a task in Claude Desktop on 3P**

An administrator who has set `coworkTabEnabled` to `false` may still find tasks available, with messages typed on the home screen opening a task and not a Chat conversation. In Claude Desktop on third-party (3P), the cause is Unified Claude, which current versions enable by default and which turns tasks on along with it. The behavior is not the same everywhere, because some devices on an earlier Claude Desktop version open a Chat conversation from that home-screen message.